**Two workspaces now, one ZDR and one 30-day. How does my service target the right one?**

The mechanism differs by platform. On the Claude API, give each workload a credential for every workspace it uses, for example a service account's federated token. A service that sends both zero data retention (ZDR) traffic and 30-day-retention traffic therefore needs a credential for each of the two workspaces. Claude Models on Google Cloud (Anthropic managed) and Claude Platform on AWS work another way: there, each request names the workspace it goes through.